A tech lead at an online education company notices that his engineers lose concentration as they bounce between planning, coding and updating tickets, pasting text from one window to another. Before trying a fix, he wants to hear what a vendor claims it would change.

Tom Moor, Head of Engineering at Linear, spoke to this in Anthropic's June 18, 2025 announcement of remote MCP support in Claude Code. An MCP server connects Claude Code to an outside service, and Linear offers one. Moor said that with structured, real-time context from Linear, Claude Code can pull in issue details and project status, so engineers can stay in flow when moving between planning, writing code and managing issues. He summed it up as "Fewer tabs, less copy-paste. Better software, faster." The claim is Moor's own account of the integration.